A logistics company's backend lead has a freshly ported codebase that finally compiles, but it falls over as soon as anyone starts it. She wants to know where her agents should get their next to-do list. Anthropic's July 16, 2026 article "How Anthropic runs large-scale code migrations with Claude Code" covers this in step 5 of its six-step process. The crashes from the smoke test are the mechanical source of truth at this stage, much as the compiler's error list is in step 4. Nobody has to decide by hand what is broken, because the smoke test finds the crashes. The fix to the loop is to sort the issues into categories: crashes are grouped by root cause, and adversarial subagents review those groups.